**400 vs. 404 when updating a workspace's rate limits: what triggers each?**

For `POST /v1/organizations/workspaces/{workspace_id}/rate_limits/{rate_limit_id}`, the Set Workspace Rate Limits endpoint in the Claude Admin API, each status has two causes.

A 400 means the request is invalid or the workspace is archived. An archived workspace therefore doesn't show up as "not found."

A 404 means the workspace can't be found, or `rate_limit_id` points to a rate limit group that this workspace can't use.

When a 404 comes back for a workspace ID you know is right, check the group next. Listing the workspace's limits with `include_inherited=true` returns the groups you can set limits for, each with its `rate_limit_id`. The update endpoint isn't available on Claude Platform on AWS.